**Q: Was the July 2026 Claude voice mode update phone-only, and who got it?**

It wasn't limited to phones. Anthropic released the July 23, 2026 update to Claude's voice mode on mobile, desktop and web, and made it available to all chat users. The release was labeled a beta. It added Claude Opus and Claude Sonnet alongside Claude Haiku, access to connected tools such as Gmail and Slack, and many more languages. Although every chat user received the update, the contents vary by plan: Free users get Claude Haiku, one connected tool and every available language, and paid users also get the other models and all of their connected tools.